**Tool discovery in the Claude for Government connector wizard**

Tool discovery is the part of the Claude for Government connector wizard that tries to list the tools an MCP server offers, so that the administrator can set policy on them. It runs from the administrator's own browser and is best-effort. Many servers cannot be reached this way, for example because they require authentication or sit on a private network. When discovery can't list them, tools can always be added by name on the next step of the wizard.